Disable API Key and Enable API Key are a pair of POST endpoints in the Claude API's beta organization API. Disable API Key turns an API key off until it is enabled again. Enable API Key turns a disabled API key back on. Both identify the key by the `{api_key_id}` segment of the path.

```
POST /v1/organizations/api_keys/{api_key_id}/disable
POST /v1/organizations/api_keys/{api_key_id}/enable
```